After clearing the browser cache twice, a developer at a regional airline still sees only the subsidiary workspaces' organizations in Claude Console. He wants to create an Admin API key at the very top of the company's Claude Enterprise setup for a reporting script, and he is about to file a bug.

Nothing is broken. A Claude Enterprise parent organization centralizes identity across all linked organizations. It carries no workloads and does not appear in Claude Console at all. Claude Console only ever shows the Claude Console organizations linked beneath the parent, so the parent can't be chosen when creating an Admin API key.

For the Compliance API, he has two routes. The primary owner or an organization owner can create a Compliance Access Key in claude.ai for full access. For Activity Feed access, an organization admin creates a Console Admin API key while the Compliance API is enabled for that organization.